**Q: A colleague told me the join token for a Zoom Events session comes under the sessions read scope. Is that true?**

Your colleague is right. Get ticket session join token by Event ID and Session ID is listed under both `zoom_events_sessions:read` and `zoom_events_sessions:read:admin`, two Zoom classic OAuth scopes described as "View event session information". The classic scopes reference in the Zoom plugin (Anthropic's knowledge-work-plugins repository) gives each of them seven associated APIs. Besides the join token call, they are List sessions, Get the session information, List session reservations, List session interpreters, List session polls and Get session livestream configuration.